Resuming a session after SIGTERM stopped its `claude -p` run (Claude Code's non-interactive mode) doesn't pick up the unfinished turn by default. That turn stays untouched, and the conversation follows whatever prompt comes next. If Claude Code should carry on with the cut-off turn at resume time, the setting to use is `CLAUDE_CODE_RESUME_INTERRUPTED_TURN=1`.